**Q: Is it true that Anthropic's educators now put mindsets ahead of specific prompting habits?**

Yes. Anthropic said in its August 20, 2026 post on Claude Academy that its education team had shifted from emphasizing specific behaviors toward broader, more durable mindsets, such as "today's AI is the worst AI you'll ever use" and "verify in proportion to the stakes." Its reasoning was that AI changes too fast for feature mastery alone to produce lasting AI fluency. As an example, Anthropic said the once-useful behavior "describe your audience" had become less important with the newest models at that time, because Claude would ask for that information if it was needed for a high-quality output.